Why would a model keep reasoning over a trivial question after the prompt told it not to deliberate? With Claude Fable 5.2, that is known behavior. Anthropic's tests found that an instruction to skip deliberation didn't prevent thinking at `medium` effort and above, although Claude Fable 5.1 usually follows one. At `high`, `xhigh`, and `max`, Claude Fable 5.2 thinks before nearly all replies. If the time or cost on easy turns is too high, drop those turns to a lower effort level.